**A conversation over round two**

Two engineers are hill-climbing a Claude-powered research assistant: they run a fixed eval, change the app, and rerun. An analyzer subagent has read the train-split transcripts and drafted a proposal.

**Mira:** The analyzer wants to drop the paragraph on search etiquette, and it lists five cases that should recover.

**Tom:** Does it list any that should break? Transcripts display what that paragraph makes the model do. Whatever it quietly prevents or enables leaves no visible action, so a removal has to name its expected regressions too.

**Mira:** It doesn't. The evidence is also paraphrased.

**Tom:** Send it back. For every trace it cites, we need the lines quoted verbatim and the file path, such as `v1/traces/case17_rep2.json`. The pattern is `<vN>/traces/<case_id>_rep<k>.json`. Our `report.html` came from the full viewer, so it should add `report.html#tab=transcript&ex=case17&cmp=v1&rrep=2`, which takes us straight to that rep.

**Mira:** I could patch it by hand. Three failing questions mention battery recycling, so I'd add a line about that topic.

**Tom:** That would memorize the content of the failure. Train-case nouns pasted into a prompt lift train and do nothing for held-out cases. What is the behavior behind those three?

**Mira:** The assistant stops after one search result.

**Tom:** Then the change should describe that. We've also reworded this prompt sentence once already. This early in the loop, a round on a different lever, like the search tool's description or an API parameter, can show us where the headroom is.